A mobile study app streams explanations from the Claude API into a chat bubble. Its developer planned for the moment when a second model steps in after the first declines midway: her code wipes the bubble and waits for a fresh answer. Students now see replies that begin in the middle of a thought.

The wipe is the bug. Under server-side fallback, a beta feature (header `server-side-fallback-2026-07-01`) that retries a refused request on another model inside the same API call, the fallback model continues from the text that already streamed. Whatever is on screen stays valid at the handover.

When a `content_block_start` event brings a block of type `fallback`, she should leave the bubble alone and append the later `text_delta` fragments to it. Removal is needed in a different case: if the stop reason is `refusal`, no model answered and the text should be discarded.